**Where to find the official MCP authorization extensions**

A developer who wants to read the specification of a Model Context Protocol (MCP) authorization extension, study a reference implementation, or look through the source code can find all three in one place on GitHub. The official extensions that supplement MCP's core authorization are published at https://github.com/modelcontextprotocol/ext-auth, the repository named `modelcontextprotocol/ext-auth` and usually shortened to ext-auth.